**Never added, revoked or expired: sorting out an inactive CA**

An inactive certificate authority (CA) on a Claude Enterprise MCP tunnel has two remedies. Add it if it was never on the tunnel; replace it if it was revoked or has expired. The OpenSSL check of a server certificate can't reveal either case, since it only compares files on your machine. So before that check, unless you added the CA earlier in this same task, print the SHA-256 fingerprint of `ca.crt` and ask an Owner to find it under **Certificates** on the tunnel's page.